**Q: If under 2% of agent turns run past 16k tokens, a 16,384 cap should be harmless, right?**

The share of long turns is small, but the attempts that hit the cap seldom succeeded. In Anthropic's internal repository-task runs with a 128,000-token output cap, turns above 16,384 tokens made up 0.56% for Claude Opus 5.5, 0.46% for Claude Fable 5.1 and 1.7% for Claude Fable 5.2.

With the cap set to 16,384, attempts that it ended passed only rarely: 1 of 66 for Opus 5.5, 9 of 117 for Fable 5.1 and 20 of 226 for Fable 5.2. In the Opus 5.5 and Fable 5.2 runs, a single turn reaching the cap was enough to end the whole attempt.